`anthropic.BetaSessionResourceUpdateParams` carries a `SessionID` and a replacement `AuthorizationToken` when the Go SDK rotates the token of a GitHub repository mounted on an existing Claude Managed Agents session. The resource ID is not in the struct; it is the positional argument of `client.Beta.Sessions.Resources.Update`, and it comes from `client.Beta.Sessions.Resources.List`.

```go
_, err = client.Beta.Sessions.Resources.Update(ctx, repoResourceID, anthropic.BetaSessionResourceUpdateParams{
    SessionID:          session.ID,
    AuthorizationToken: "ghp_your_new_github_token",
})
if err != nil {
    panic(err)
}
```